The review-reputation skill, part of Anthropic's Small Business plugin, normally detects quiet customers by comparing the current gap since their last order with their own median gap between orders. It has a fallback for customers with fewer than three orders, who have no rhythm to measure. Claude is told to compare those customers to the business's median interval instead and to label them as an estimate in the report.